**Questions from a finance lead joining a project built on Claude Opus 5.6**

*I don't write code. Can I still see what Claude is like?*
Yes. Anyone who wants to chat with Claude can go to claude.ai. Our product reaches Claude Opus 5.6 (`claude-opus-5-6`) through the Claude API, which is how developers integrate Claude into applications, but you need none of that setup to have a conversation.

*The engineers quoted $4 and $20. Is that everything we might pay?*
Those are the base rates for Claude Opus 5.6: $4 for every million input tokens and $20 for every million output tokens. The full picture is on the Pricing page of the Claude Platform docs, which also gives batch discounts and prompt caching rates. Use that page when you build a forecast.

*How long can we count on this model being offered?*
Anthropic commits to retiring Claude Opus 5.6 no sooner than December 21, 2027. Dates differ by model: for Claude Fable 5.2 the commitment is November 9, 2027, and for Claude Haiku 5.5 it is October 7, 2027. The Model deprecations page in the Claude Platform docs records where each model stands in its lifecycle and what retirement commitment applies to it, and it covers every model.

*Who answers questions our own team can't?*
There are two places to ask. Anthropic's support team is reachable at support.claude.com, and the Discord community is at anthropic.com/discord.